An organization that wants to see how much each of its skills is used can pull those numbers from the Claude API, provided it is on a Claude Enterprise plan. The request needs an API key that carries the `read:analytics` scope, and it uses the GET method against `https://api.anthropic.com/v1/organizations/analytics/skills`. The name of this endpoint is Get Skill Usage, and it returns skill usage metrics for the organization in skill-name order.